**Exit codes of `drop_block_probe.py` and `prefix_diff.py`**

`drop_block_probe.py`, the Python script that replays captured Claude API conversations to test preserved thinking (the binding of thinking blocks to earlier history on models such as Claude Mythos 5.2), signals its result through the exit code. It exits 0 with no break, 1 when a conversation was inconclusive, and 2 when at least one conversation broke. These codes are not ordered by severity. `prefix_diff.py`, which compares consecutive requests, exits 1 on any mismatch or chain break. In CI, a non-zero exit is the signal.